The Brevo plugin for Claude is, according to its Claude marketplace listing, "Available on all Brevo plans." The plugin connects a Brevo account to Claude for analyzing email campaigns, looking up contacts, exploring audience segments and creating drafts. The availability statement refers to Brevo's own plans, and it names none of them as excluded.